Listing text goes back into a Printify product only after the seller approves it: that is the order of work when Claude writes Etsy copy for a Printify shop with this plugin. Before approval, Claude has read the product, done keyword research and drafted the text. The plugin that follows this sequence is called Print on Demand Listings for Etsy.